Support tickets keep reaching Nadia, who maintains a sales training portal with embedded Zoom meetings. Some trainees report that they can't present their screen, and she wants the page to find out early what each visitor's browser can handle.

The Zoom Meeting SDK for Web has a method for this. As shown in the Zoom plugin for Claude, `client.checkSystemRequirements()` checks browser compatibility and returns an object with three relevant properties. `video` shows whether video is supported, `audio` does the same for audio, and `screen` covers screen share.

```javascript
const compatibility = client.checkSystemRequirements();
console.log('Video supported:', compatibility.video);
console.log('Audio supported:', compatibility.audio);
console.log('Screen share supported:', compatibility.screen);
```

Here `client` is the meeting client object. For the presenting complaints, Nadia reads `compatibility.screen`, and the other two properties answer the matching questions about video and audio support.